**Keeping the original messages when a Claude API summary is declined**

Deleting a conversation's history as soon as a summary has been requested is unsafe on the Claude API, because the summary may never be written. Safeguards can decline the summarizing call, and no fallback model is tried when they do. The original messages are then what the application has left, so it should retain them. This outcome of compaction is signaled by `stop_reason: "refusal"`. Under threshold compaction there is a second sign, a `compaction` block in the response with this value:

```json
{"content": null}
```